Restricting a report to fast mode traffic and then splitting it by model combines a filter with a grouping, as in `speeds[]=fast&group_by[]=model`. Claude Console organizations can do either operation by API key, workspace, model, service tier, context window, data residency or speed. The place to do so in Claude Platform's legacy Usage and Cost API is `/v1/organizations/usage_report/messages`, called with Admin API credentials. For a new integration, prefer the beta Usage and Cost Analytics API.